**Since a Claude Linked billing token is scoped to one customer, it's not really sensitive, is it? I'd paste it into a support ticket.**

Please don't. The scoping is real: in Linked billing (Claude Platform OAuth, in beta), each customer's OAuth access token can bill only the customer it belongs to, so a bug or leak can't charge anyone else. That narrows the damage without removing it. Anyone holding the token can run up charges on that customer until it expires, and an access token lasts at most 1 hour. Treat it as a secret and keep it in a store that only your refreshing service can read. Should one leak, unlink the customer first, then link them again.